Each time Priyanka changes her TypeScript chatbot, which talks to a Model Context Protocol (MCP) server for her museum's catalogue, she runs the compiler by hand and then fixes the permissions on the output file in a second step. She keeps forgetting the second step.

The TypeScript version of the "Build an MCP client" tutorial (Node.js 24 or higher, TypeScript MCP SDK 2.0.0 or higher) folds both steps into one npm script. It has her update `package.json` with two things, the module type and a build script:

```json
{
  "type": "module",
  "scripts": {
    "build": "tsc && node -e \"require('fs').chmodSync('build/index.js', '755')\""
  }
}
```

The `build` script first runs `tsc` to compile the code. It then uses a short Node.js command to set mode `755` on `build/index.js`, which makes the file executable. The `"type": "module"` line is part of the tutorial's setup as well, so Priyanka adds it together with the script.